The first proctored (supervised) certification among AI labs to use the trusted infrastructure for skills, credentials and verified outcomes that Pearson applies across professional licensure: that is how Anthropic's Claude certification was characterized in the July 23, 2026 announcement of the program's expansion. The claim came from Pearson's President of Enterprise Learning and Skills, Vishaal Gupta.